**Q: Minimum viable anomaly detection for agents?**

In Anthropic's Zero Trust for AI agents guide, the minimum is the Foundation tier: threshold-based alerts for obvious deviations, backed by an automated first-pass triage. You define thresholds for metrics like API call rates, data access volumes and error frequencies, and you alert when a threshold is exceeded. The triage step is part of the floor too. Every alert is routed through an automated first-pass investigation before a human sees it. Higher tiers strengthen this with statistical methods at Enterprise and machine learning models at Advanced.